**Q: I want my agents to browse, but I need to control the queries and URLs myself. What should I use on a self-hosted Claude Managed Agents server?**

Give the agents web access through an MCP server of your own, and skip the `web_search` and `web_fetch` tools. Those two tools are run by your inference provider, and their queries and URLs can carry session text to the provider's search service and to the sites being read. The server's domain settings don't close that gap, because every query still reaches the search service whatever the domain lists say. For the case where queries and URLs have to remain under your control, your own MCP server is the recommended route.